A junior developer at a sheet-music store has confirmed that the shop's login service can't verify ES256, and she is writing instructions for whoever is allowed to change how Claude account tokens are signed. For Sign in with Claude (beta), that person needs the Admin role in the Claude Console organization. Her note lists the steps:

1. Go to the OAuth apps page at https://platform.claude.com/customers/oauth-apps and open the store's app.
2. Select the **Settings** tab.
3. Set **ID token signing algorithm** to **RS256**.
4. Click **Save changes**.

She adds a warning that the change takes effect within 2 minutes. Until it does, an ID token (the signed token from a sign-in) might use ES256 or RS256, and a service that accepts only one of them might reject a sign-in.